**Undocumented admin routes removed from Claude for Government**

Release 2026.11.19.1 of Claude for Government removed a few undocumented admin routes, and the removal was marked as a breaking change. The Admin Console was not affected, and the documented APIs continued to work as they had before. The risk fell on scripts that called one of the undocumented routes. If such a script stops working, its owner should contact their Anthropic representative.